**I run a faculty development office. Does Anthropic have any training aimed at people who teach, as opposed to developers?**

Yes. Claude Academy offers a course called "AI Fluency for educators," built for faculty, instructional designers, and education leaders. It helps those groups apply the 4D AI Fluency framework (Delegation, Description, Discernment, and Diligence) in three areas: course design, learning materials, and teaching practice. Someone who leads a faculty development office fits the education leader audience, and the instructors and instructional designers on your staff are the other two groups the course names. The focus throughout is on each participant's own educational work.